**When extracted note data should come out as FHIR**

A user who needs FHIR resources from clinical notes, not flat records, has to name FHIR as the target. That mention is the condition under which Claude is told to offer a FHIR conversion of records that have already passed through validation. Without it, flat records are what the user gets by default. This rule belongs to clinical-note-extract, the chart-abstraction skill published by Anthropic in the anthropics/healthcare repository on GitHub, where FHIR export is marked as optional.